Which breach standard a goods demand letter invokes depends on how the goods were delivered, according to Anthropic's claude-for-legal repository. One delivery points to the perfect-tender rule of Uniform Commercial Code (U.C.C.) § 2-601. Several shipments, lots or deliveries over time point by default to the installment-contract framework of U.C.C. § 2-612, in place of both § 2-601 and the single-delivery buyer's-remedies framework of § 2-711. This is a drafting rule of the litigation-legal plugin's `/demand-draft` skill, whose instruction to Claude is "Do not conflate them."